**Q: A colleague insists that the `auto` permission policy for Claude Managed Agents only exists in the 3.x line of the Java SDK. True?**

No, the cutoff is earlier. `BetaManagedAgentsAutoPolicy`, the Java class for the `auto` policy, needs version 2.63.0 or newer of the Anthropic Java SDK (`com.anthropic:anthropic-java`). A 2.x release from 2.63.0 onward qualifies, and so does a later one such as 3.24.0:

```xml
<dependency>
    <groupId>com.anthropic</groupId>
    <artifactId>anthropic-java</artifactId>
    <version>3.24.0</version>
</dependency>
```

Plan for the behavior along with the version. With `auto` in effect, an agent's tool call can pause for approval, and the event loop that streams the session's events answers it. Unattended runs should answer `deny`, and no run should answer `allow` to every paused call.